Mechanics at a bike-share company get a "Your turn to reply" notification each time the repair-scheduling agent stops. Often there is nothing to reply to, and they have begun muting the app.

In Claude Managed Agents, `session.status_idle` covers several situations, and the `stop_reason` attached to the event explains which one applies:

- The agent is waiting for a `user.message` before it continues working.
- The agent is blocked until the client sends a `user.custom_tool_result` or a `user.tool_confirmation`. This state appears as `stop_reason: requires_action`.
- The session is paused because it reached its budget cap.

The app should read `stop_reason` before choosing a notification. Only the first case calls for a chat reply. The second needs a tool result or an approval, and the third needs someone who looks after spending. With async tools, a call can also wait on the client without any idle event.